A wholesale coffee roaster with a few hundred café accounts asks for a list of everyone who owes money, with no limits. He assumes a full list is the safest request.

According to the data sources reference of the report-builder skill, in Anthropic's small-business plugin, that request fails. An unconstrained QuickBooks aging call, meaning one with no narrowing arguments, fails on any real book. On a mid-size ledger the AR aging summary, which groups customer balances by how overdue they are, returns well over a hundred thousand characters. That overflows the tool output limit, and nothing usable comes back.

The reference adds: "This is not an edge case; it is the normal result for a business with a few hundred customers." The skill therefore tells Claude always to pass narrowing arguments, such as a cap on how many balances return.